**If someone learned the external ID for our EFS storage roles, would that be enough to get into the bucket?**

The external ID is only one of several requirements. Each IAM role for Enterprise Frontier Safeguards (EFS, beta) customer-owned storage on Amazon S3 trusts a caller only when all of these hold:

- The caller is a role in Anthropic's AWS account, `804820989669`.
- It is in Anthropic's AWS organization.
- Its name starts with `anthropic-storage-broker-`, or with `anthropic-review-broker-` when the target is the `review` role.
- It supplies your external ID.
- It supplies a source identity from the set permitted for that particular role.

To read the exact conditions, open the setup file you got from the Claude Console, which contains every role's full policy.